Dynamic workflows for Claude Managed Agents were released on October 9, 2026, as a beta on the Claude Platform. The account type listed for the release is API. The feature, in which an agent writes a program that sends out many agents in phases and merges the results, is offered under this header:

```
managed-agents-2026-04-01
```